A product photographer has a folder of shots that all need the same edit, plus a layered file full of unnamed layers. Before trying anything, she wants to know what kinds of help Claude offers inside her editing software.

The Claude marketplace listing for Affinity names three key capabilities of the Affinity MCP server, the link between Claude and the Affinity by Canva desktop app. The first is automating repetitive tasks, with naming layers and batch image edits given as the examples. The second is building new tools and workflows with custom dialogs directly in Affinity. The third is saving favourite workflows as reusable scripts in Affinity's Scripting panel.

Both of her chores match the first capability. If one of the workflows proves useful, the third lets her keep it as a script for later shoots.